**Troubleshooting: a Claude Security webhook receiver stopped accepting messages**

**Applies to:** projects moved from the earlier version of Claude Security to the new experience. Claude Security is in beta for Enterprise plans and can send a webhook when a new finding is added.

**Symptom.** A service that receives a moved project's webhooks and checks their signatures now refuses the messages.

**Cause.** A project's webhooks are copied where possible, but every webhook other than a Slack one gets a new signing secret and Standard Webhooks signatures. A receiver that verifies signatures rejects messages until it is updated. Refused messages are dropped after a few retries, so fix this promptly. Slack webhooks need no change.

**Fix.**

1. Open Webhooks and click "Rotate signing secret."
2. Copy the secret right away, because it is shown only once.
3. Add the secret to the receiver, using a Standard Webhooks check.
4. If the webhook is off, turn it on.
5. Click "Send test event."

**If something still looks wrong afterward.** Two other changes in the new experience affect receivers.

- *Nothing arrives when a scan finishes.* This is expected. Scan completed events are no longer sent, so logic that waits for one has to be removed or reworked.
- *The receiver fails while reading a finding's ID.* Finding IDs are now strings, and the receiver should parse and store them as strings.